Inside the driver for a school-lunch ordering agent sits a growing pile of `if` statements. Each one checks a flag and bails out when the action isn't allowed in the current deployment, for instance running scripts on the page.

Those guards duplicate something the beta browser toolset in Anthropic's Python and TypeScript SDKs already does. Each browser action is a member, and a member turned off through `configs` never reaches the driver: the SDK refuses a call to a disabled member before the developer's code runs. In Python:

```python
browser = MyBrowser(backend, configs={"javascript_exec": {"enabled": False}})
```

`MyBrowser` is the team's own subclass of `BetaAbstractBrowserToolset20260801`. With this setting, the method behind `javascript_exec` can stay in the class for deployments that want it, and the flag check inside it can go. Only members being changed need to be listed.